To have an employee's connectors already in place at login, an organization connects its identity provider to Claude and selects the MCP (Model Context Protocol) connectors that it wants enabled. This is the setup that Anthropic describes for enterprise-managed authorization, the Claude feature announced on June 18, 2026 for authorizing connectors centrally.